After hearing that Claude Fable 5.2 rejects certain reasoning and function-calling settings, the engineer behind an energy-grid forecasting assistant blocks out days to rewrite request code. The assistant currently runs on Claude Opus 5.6.

That part of the rewrite isn't needed. Claude Fable 5.2 has two Messages API rules here: adaptive thinking is always on, and forced tool use (`tool_choice` of `{"type": "any"}` or `{"type": "tool", "name": "..."}`) isn't supported. Neither rule is a change for code coming from Claude Opus 5.6, Claude Opus 5.5, Claude Fable 5.1, or Claude Mythos 5.1.

This finding covers only the `thinking` and `tool_choice` rules, and other differences still deserve a check. For example, a conversation that switches from Claude Opus 5.6 to Claude Fable 5.2 loses its earlier reasoning, and a Claude Fable 5.2 request that fails the API's prefix check returns a 400 error.